A developer in a Claude Code session can surface risks and dependencies, link issues to epics, or get a summary of the week's work without moving to another tool. The same session can turn a pull request into a draft Jira issue or look up related Confluence docs. These requests are made in natural language, and the plugin whose listing describes them is Atlassian Teamwork Graph CLI.